**Which MCP tunnel release pairs `v1.0.0` with `v0.4.9`**

A Claude Enterprise MCP tunnel may show image versions that look unrelated to each other: `v1.0.0` for the proxy image, named `tunnel-gateway`, and `v0.4.9` for the tunnel client image, named `tunnel-client`. These two images ship alongside a third component, the Helm chart called `tunnel` at version `3.0.0`. Together the chart and both images make up release 3.0.0.